**I keep hitting `-32603 Call handle error` on Zoom MCP. That's an auth problem, so I should make a new token, right?**

The Zoom plugin's zoom-mcp runbook doesn't treat it as a token issue. It gives the likely cause of `-32603 Call handle error` as missing required parameters or a server-side call handling failure. The token problems in its troubleshooting table carry a different code, `-32001`.

The runbook's fix is to re-check the required arguments against the live schema, confirm that none has been left out of your call, and then retry.